**Finding what a deleted sandbox would leave behind**

Cleanup after sandbox deletion depends on one last edit when self-hosted Claude Managed Agents adopts Agent Sandbox `v1beta1` on GKE. In every environment's namespace, list the objects owned through the old API:

```bash
kubectl -n cma get pvc,secrets,pods,services -o jsonpath='{range .items[?(@.metadata.ownerReferences[0].apiVersion=="agents.x-k8s.io/v1alpha1")]}{.kind}/{.metadata.name} {end}'
```

Give each result a JSON patch that sets `/metadata/ownerReferences/0/apiVersion` to `agents.x-k8s.io/v1beta1`. Where an admission policy blocks Secret changes, drop Secrets from the list, and remove the `<sandbox-name>-nonce` prefixed Secrets yourself each time a pre-move sandbox is deleted, or its session can't get a new sandbox. Looping over these patches is step 6, "Update owner references."